**`UnhandledMatchError` from `MessageParam::with()` after upgrading the Claude PHP SDK**

*PHPStan is green, so I assumed the upgrade was safe. Now `MessageParam::with('Hello, Claude', 'user')` crashes. Why?*

A clean PHPStan run doesn't cover this case. In the PHP SDK for Claude API version `2026-10-21`, `role` comes first in `MessageParam::with()`, and your call still passes content first and role second. PHP throws `UnhandledMatchError` for arguments in that old order, and PHPStan gives no warning about it. The same mistake surfaces as a `TypeError` when `content` is a list or when `role` is an enum case. Look through your positional calls and swap the two arguments, or use the role's own class, as in `UserMessageParam::with('Hello, Claude')`.